**Effort level argument for `/ship`**

`low`, `medium`, `high`, `xhigh`, and `max` are the effort levels that Claude Code's `/ship` command accepts as an argument. The level you type sets the effort of the review that Claude gives your change, and the default is `high`. Only `/ship` takes this argument; `/steward` doesn't. When you combine it with other arguments, put the level first:

```text
/ship low +my-lint-bot
```